**Sign-in can fail even with a route and split metadata**

An OAuth authorization server can have a route on a Claude Enterprise MCP tunnel and published split metadata, and sign-in to a newly added MCP server can still fail. This concerns authorization servers that are internal or that block Anthropic by source-IP allowlist. One cause is the new MCP server not naming the authorization server's route hostname. Before adding the custom connector, open that MCP server's `/.well-known/oauth-protected-resource` and confirm the hostname appears in `authorization_servers`.